**Declined turns left in Claude API history**

A declined turn is one that ended with `stop_reason: "refusal"` on the Claude API. While it stays in the conversation, adding more turns usually produces another refusal, which is the same outcome as resending an identical request to the same model. For message threads, the rule is to start another thread after a refusal, and the SDK's thread helper handles that step for you. Threads make an exception to this rule when the thing declined was a summary.